An HVAC manual-search tool is adding contractor-paid Claude usage. Its developer has the app's client ID from the Claude Console and wonders what credential accompanies it when the server begins an approval.

For Linked billing (Claude Platform OAuth beta), the pushed authorization request to `https://auth.claude.com/v1/oauth/par` carries a client assertion beside the client ID. A client assertion is a JWT from your identity provider, issued for your app's **Expected audience**. Python code can read it from a file:

```python
assertion_file = Path(os.environ["CLIENT_ASSERTION_FILE"])

client_fields = {
    "client_id": CLIENT_ID,
    "client_assertion_type": "urn:ietf:params:oauth:client-assertion-type:jwt-bearer",
    "client_assertion": assertion_file.read_text().strip(),
}
```

These fields go in the request's JSON body with the rest of the approval's details. Read the file for each request, because the JWT in it rotates. Keep it separate from the federation JWT that `ANTHROPIC_IDENTITY_TOKEN_FILE` names, since the two usually need different audiences. Parameters can change during the beta.